**Adding missing methods to a Zoom listener class**

A Zoom Meeting SDK listener that lacks required pure virtual methods is repaired in four steps. The compiler's message shows which methods are absent, and the SDK header file supplies their signatures. Each method then goes into the .h file and the .cpp file, and marking it `override` catches a signature that does not match. The Zoom plugin's Windows guide in `anthropics/knowledge-work-plugins` gives this sequence as its solution to the error "cannot instantiate abstract class".